A business owner asking AI to research a topic should say more than the topic's name. The prompt ought to cover the work the business does, the goal the owner is pursuing and the particular information the owner is after. Providing these three pieces of context is what makes Description effective, Description being the term that the Claude Academy course AI Fluency for Small Businesses uses for conveying a vision to the model.